**To save tokens I trimmed `tools` down to my own tool on the second request. Now I get "but no `web_search` tool was provided". Why?**

Claude's previous `tool_use` response left a web search waiting, and your follow-up no longer defines it, so the Messages API rejects the request with a 400 `invalid_request_error`. Send the same `tools` array as before.

A related 400 appears when text or other content follows the `tool_result` blocks in that follow-up. Its message includes "was found without a corresponding `web_search_tool_result` block", or "only tool_result blocks are allowed" if you use programmatic tool calling. Remove the extra content to fix it. The wording quoted here is for web search, and the names in these messages differ for other server tools.